After deploying Claude in Microsoft Foundry, you need its endpoint information, and the portal has two layouts. In the classic one, models are deployed from **Model catalog**, and endpoint details are under **My assets** > **Models + endpoints**. In the new one, go to **Build** > **Models**, open the deployment, and read the URL (**Target URI**) and API key (**Key**) from **Details**. The control that tells you which layout you are in is the **New Foundry** toggle: on is new, off is classic.